During a long repair, a developer at a language school asked the admin for two installer credentials, because the first attempt failed. The student-records tools now answer Claude again, and a copy of the second credential still sits in the Kubernetes cluster.

Clearing these up is the final part of switching a Claude Enterprise MCP tunnel to a certificate authority (CA) that setup added. An Owner (Owner or Primary Owner) opens the tunnel's page from **Organization settings > Tunnels** in claude.ai and, under **Setup tokens**, revokes every setup token obtained for this install. A token that is already revoked needs no action.

On Helm, any `tunnel-setup` Secret is deleted as well:

```bash
kubectl -n mcp-tunnel delete secret tunnel-setup --ignore-not-found
```

The `mcp-tunnel` Secret is a different object and stays, since it holds the CA. Docker Compose prompts for the setup token, so the Secret step is for Helm.